One check decides how to clear a blocked memory store path in self-hosted Claude Managed Agents (beta): is some worker still serving a session there? A yes means hands off, since the owning worker cleans up the folder once it is done with that session. A no means the folder can go, at the cost of whatever unsynced edits it held. This decision comes up when a worker logs `something already exists at the memory store's path`, and that same line names the directory in question.